**"Allow local MCP servers" in Organization settings**

"Allow local MCP servers" is a beta Claude Desktop control that Enterprise plan owners find in Organization settings > Plugins > Connectors. With it turned off, the local MCP (Model Context Protocol) servers that users add in Claude Desktop don't start. The switch leaves one path open: desktop extensions can still run local servers. An owner who wants those stopped as well also has to choose "Block all desktop extensions". The control needs Claude Desktop 4.29.0 or later and no MDM tool.